**Do I need our org UUID to fetch organization details?**

*Writing a health check against the Claude Admin API. I assumed the path would be `/v1/organizations/<uuid>`, but I'd have to dig that ID up first. Is there a shortcut?*

No ID goes in the path. The Admin API, which manages the organization itself rather than sending messages, returns organization info from `GET /v1/organizations/me`. With curl, include an `anthropic-version` header, which every request needs:

```bash
curl https://api.anthropic.com/v1/organizations/me \
  -H "x-api-key: $ANTHROPIC_API_KEY" \
  -H "anthropic-version: 2026-10-21"
```

Here `ANTHROPIC_API_KEY` holds an Admin API key (`sk-ant-admin...`). The Python SDK call is `client.beta.organization.retrieve()`, available in releases from August 26, 2026 on, and the `ant` command-line tool does the same thing with `ant beta:organization retrieve`.